Lucas wants stricter rules for contractors' AI coding agents than for senior engineers'. His trouble is that he cannot reliably match Claude Code activity to a named developer or team, so everyone gets the same blanket policy.

Endor Labs AI Governance uses the Claude Compliance API to pull Claude Enterprise users, roles and groups. It attributes Claude Code activity to real developer identities, so security teams can apply role- and group-aware guardrails across their AI coding agents. Lucas can base his rules on the roles and groups that already exist in his Claude Enterprise organization.

Setup starts with the Primary Owner enabling the Compliance API in Organization settings > API; Owners see that page but not the toggle. The Primary Owner or an Owner then creates an access key, and the Endor Labs setup guide covers the connection.